**`OTEL_LOG_TOOL_DETAILS` with Code Mode**

`OTEL_LOG_TOOL_DETAILS` is a Claude Code telemetry variable to leave unset if your OpenTelemetry backend shouldn't receive values that code passes between tool calls. The concern comes from Code Mode, the experimental feature in which Claude writes JavaScript that makes several tool calls in one step. That code can read a value, such as a token in a file, and pass it to another call. Code Mode with OpenTelemetry events and metrics on requires Claude Code v2.1.329 or later.